Earnings Reviewer is a plugin listed in the Claude marketplace at claude.com/marketplace/plugins/earnings-reviewer. Its listing sums up the workflow in a single line: "Earnings call and filings to model update to note draft." That line names three stages in order. The earnings call and the company's filings are the starting material, the financial model is updated next, and a draft note comes at the end.